**The `tags` filter: `claude_project` and `claude_apps`**

`tags` filters the Claude API's beta Get Cost By Dimension report by tag value. `tags[claude_project][cost_code][]=CC4410` checks the tags of the claude.ai Project where the usage ran. `tags[claude_apps][cost_code][]=CC4410` checks the value that `tags.claude_apps[cost_code]` shows in `group_by[]`. Keys and values travel in the URL and can appear in request logs. A request with this filter gets a 400 when it uses a parent organization's API key or when the organization can't use these tags. Organizations with HIPAA readiness enabled cannot use the endpoint at all.

```http
GET /v1/organizations/analytics/cost?starting_at=2026-09-01T00:00:00Z&tags[claude_project][cost_code][]=CC4410
anthropic-beta: analytics-usage-cost-2026-08-24
```